**Question: Are `title` and `citations` mandatory on a `document` block that points to an uploaded file? Every Claude example I copy seems to include them.**

Both are optional. A `document` content block that references a Claude Files API upload works with just `type` and `source`. You can add `"title"`, such as `"Q4 Report"`, and `"citations": {"enabled": True}`, which enables citations. In Python (SDK 0.124.0 or later, no beta header):

```python
import anthropic
from pathlib import Path

client = anthropic.Anthropic()
uploaded = client.files.upload(file=Path("report.pdf"))

document_block = {
    "type": "document",
    "source": {"type": "file", "file_id": uploaded.id},
    "title": "Q4 Report",            # optional
    "citations": {"enabled": True},  # optional
}
```

The two fields sit at the top level of the block, next to `source` and not inside it. Put the block in the user message's `content` list in `client.messages.create()`.